A freelance podcast producer has a 90-minute filmed conversation and wonders whether he can try an AI editing tool on it before paying anything. The Claude marketplace listing for the Eddie AI plugin speaks to this: "New accounts get 500 free credits, about two hours of imported footage." The listing expresses the credits in terms of footage brought into Eddie, and the two-hour figure is approximate. By that estimate, his 90 minutes fall within the free allowance. The offer applies to new accounts, so it concerns him if he has just signed up. To try it, he would upload the recording to Eddie, give Claude the project link and ask for the cut he wants.